**Create and List Bundle Domains (Claude Tag API, beta)**

Create Bundle Domain allows or blocks requests in the sessions that can use a Claude Tag Bundle. List Bundle Domains, on the same path, shows the hosts that the Bundle allows or blocks, newest first by `created_at`.

```
POST /v1/organizations/claude_tag/bundles/{bundle_id}/domains
GET  /v1/organizations/claude_tag/bundles/{bundle_id}/domains
```

In an Anthropic-hosted environment, a Bundle Domain does not apply to Claude's fetch tool or to API requests and Git operations on GitHub.